The dashboard that a construction group's developer built shows Claude Enterprise events for the roofing subsidiary, and nothing for the other four. The credential was made on the API settings page in claude.ai, which explains the gap.

A Compliance Access Key, the credential for Claude's Compliance API, has its reach fixed at creation. Keys from the claude.ai API settings page are single-organization keys, and each accesses that one organization only.

In a Claude Enterprise tenant, the parent organization centralizes identity, SSO and SCIM for the linked organizations beneath it. A key for the parent organization can access every organization under that parent. Such a key is created at admin.claude.com under Centralized Management, where the required role is parent organization owner. Because the roofing key's access was set when it was made, the developer needs a new parent-organization key to see all five subsidiaries.